A novelist on the Claude Pro plan has spent months talking through plot problems with Claude, and she has been pasting the chats one by one into a word processor to keep her own copy. A data export does this job in one request. It is available to individual Claude users on the Free, Pro, Max, and Ultra plans. She opens Settings > Privacy on the Claude web app or Claude Desktop, clicks "Export data", and receives a download link by email.

The export holds her conversation data, the user data for her account, and any voice recordings she has shared with Anthropic. It leaves out the original files she uploaded, so she keeps her manuscript drafts on her own drive. A saved Personal Finance dashboard is not yet part of the export either.